Five things need a recorded status once a cease-and-desist letter has been triaged: whether a legal hold was issued, whether the matter was created in the log, which counsel was assigned, whether insurance was tendered, and who handles internal escalation and when. The matter entry may be marked TBD and the insurance entry N-A. Together these make up the immediate-actions checklist in the triage memo template of `/ip-legal:cease-desist`, a skill in the ip-legal plugin of Anthropic's claude-for-legal repository.